**I've been hand-rolling cursor loops for years. What's the Python SDK way to walk through our organization's plugin marketplaces and then pull up a single one?**

Skip the loop. With the Plugins API (Claude Enterprise only), the object that `list()` returns in the Python SDK requests further pages by itself as you iterate:

```python
import anthropic

client = anthropic.Anthropic()

marketplaces = client.organization.plugin_marketplaces.list(owner_type="organization")
for marketplace in marketplaces:
    print(f"{marketplace.id}: {marketplace.name}")

one = client.organization.plugin_marketplaces.retrieve(
    "marketplace_01VbNcMxZaSdFgHjKlQwErTy"
)
print(one.name)
```

Passing `owner_type="organization"` keeps members' personal marketplaces out of the results. The `retrieve()` method takes a marketplace ID, sends `GET /v1/organizations/plugin_marketplaces/{marketplace_id}`, and gives back that one marketplace. Both calls need an Enterprise Admin API key with the `read:plugins` scope.